A typical AI failure can be understood as a place where properties of AI intersect, and each property can be pictured as a continuum along which a given task lands. Four such continuums, together with the failures found at their intersections, make up the working mental model that learners hold by the end of the AI Capabilities and Limitations course from Claude Academy.